**Adding Amplitude to Claude Tag and I assumed API keys were the only way. Can it log in instead?**

Yes. When a service offers a sign-in as well as a key, as Amplitude does, Claude Tag's **Add a connector** dialog shows a **How Claude authenticates** choice. **Paste an API key** is selected to begin with. To use a sign-in, select the other option, here **Sign in to Amplitude as Claude**, and click the **Continue to** button for the service. In the connect form, click the sign-in button, **Sign in with Amplitude** in this case, and sign in with an account made for Claude. Avoid your personal login, because anyone in a channel where the connector applies can use that account through Claude.